**Pulling Slack's own channel ID out of a Claude Tag API response**

Code that needs the ID Slack itself assigned should read it from under `slack` in a Claude Tag API response: `slack.channel_id` for the channel, `slack.workspace_id` for the workspace. The similarly named `slack_channel_id` and `slack_workspace_id` fields carry something else in responses and request bodies, namely the API-issued `id` values, which start with `slch_` and `slws_`. Neither kind is connected to a Claude Platform workspace ID (`wrkspc_`). The API is in beta and limited to Claude Enterprise organizations.